**Proposal feedback: one federation rule shared by several Claude workspaces**

*The proposal.* A team wants a single Workload Identity Federation (WIF) rule, enabled for all workspaces, so that jobs can swap an identity provider's JWT for a short-lived Anthropic token. Jobs would choose their account with `ANTHROPIC_SERVICE_ACCOUNT_ID` and their workspace with `ANTHROPIC_WORKSPACE_ID`, using both the Anthropic SDK and the `ant` CLI.

*On choosing the account.* This part cannot work. The matched rule determines the service account that the token acts as, along with the OAuth scope returned in `scope`. The variable, like the `service_account_id` field, is optional, and the only value it may hold is the `svac_...` ID of the rule's target account.

*On choosing the workspace.* This part is mandatory. A rule enabled for all workspaces or for several requires `workspace_id` or `ANTHROPIC_WORKSPACE_ID`. The server chooses for you only when the rule has one enabled workspace. Jobs aimed at the Default Workspace should use its `wrkspc_...` ID, because the literal `default` is deprecated, though it still works.

*On switching mid-job.* Each token is scoped to the workspace named at exchange time. A job that moves to another workspace needs a fresh exchange.

*On `ant`.* With no profile (a named configuration file), the CLI leaves `ANTHROPIC_WORKSPACE_ID` out of the exchange. Give each workspace a federation profile that sets `workspace_id`, and select it through `ANTHROPIC_PROFILE`.

*On mixing the two methods.* A field that a loaded profile sets explicitly beats the environment, and variables supply only the omitted fields. After `workspace_id` is written into a profile, exporting a different `ANTHROPIC_WORKSPACE_ID` will not redirect jobs that load it.